**`input.action` and its replacement**

`input.action` held the action name in calls from the earlier computer use tool versions on the Claude API. `computer_toolset_20260801` removes that field from member inputs and leaves the other input fields as they were. The action becomes the `tool_use` block's `name`, and a new `toolset_name` field appears. Dispatch on those two values together. Before and after, with `type` and `id` omitted:

```json
{"name": "computer", "input": {"action": "left_click", "coordinate": [500, 300]}}
```

```json
{"name": "left_click", "toolset_name": "computer", "input": {"coordinate": [500, 300]}}
```